**Tool definitions in the `tools` array of MCP sampling**

An entry in the `tools` array of a Model Context Protocol (MCP) `sampling/createMessage` request defines one tool that the client's LLM may use. It has a `name`, a `description` and an `inputSchema`:

```json
{
  "name": "get_weather",
  "description": "Get current weather for a city",
  "inputSchema": {
    "type": "object",
    "properties": {
      "city": { "type": "string", "description": "City name" }
    },
    "required": ["city"]
  }
}
```

These definitions are scoped to the sampling request and need not correspond to registered tools. Only clients that declared `sampling.tools` may receive them. Sampling is deprecated as of protocol version `2026-07-28`, and new implementations SHOULD NOT adopt it.